`--system-prompt-snapshot`, the Claude Code flag that controls whether a conversation reuses the system prompt recorded on its first request, did nothing in some sessions before v2.1.268. The affected sessions were those that don't fetch feature flags, a group that includes sessions on Amazon Bedrock, Google Cloud's Agent Platform, and Microsoft Foundry. On those earlier versions, such sessions constructed the system prompt anew with every request, whatever value the flag was given.